Your operating system narrows down how to get a terminal client for the Claude API. On Linux, macOS or Windows Subsystem for Linux (WSL), this script works:

```bash
curl -fsSL https://platform.claude.com/install/ant.sh | sh
```

macOS has a Homebrew route as well:

```bash
brew install anthropics/tap/ant
```

A source build with `go install` (Go 1.26.11 or later) is the third choice. On Windows, the script can run inside WSL, with one catch: a sign-in made in WSL is found only by code that also runs in WSL. Each route installs the `ant` CLI.